Claude's chat search, a paid-plan feature for finding information in earlier conversations, is enabled by default once it has been rolled out to an account. A user invokes it by asking naturally, for example "What did we discuss about [topic]?" or "Let's continue where we left off with [project]." The searches use Retrieval-Augmented Generation (RAG), and each one shows up in the current chat as a tool call.